**Can this Linux machine run a sandboxed Claude Security scan?**

Check four things before scanning from a Linux shell: the kernel is 5.19 or newer, the architecture is x86-64 or arm64, Python is 3.10 or newer, and you aren't root. A machine that fails any of these checks should scan in a Claude Code session instead. Ubuntu 24.04 and later releases also need the sandbox set up with `sudo`, which you request with `--sudo`. These are the conditions for the Linux-only sandbox of the `claude-security` command in the Claude Security plugin.